**What `allowMobileSimulatorToolsOutsideSandbox` doesn't override**

`allowMobileSimulatorToolsOutsideSandbox` lets an administrator keep Claude's iOS Simulator tools on in Claude Code Desktop on macOS while requiring the sandbox, with the build scripts and apps those tools run executing outside it. Two other settings win over it. If `disableMobileSimulatorTools` is `true`, or if `allowedWorkspaceFolders` is set on the Mac (which turns the tools off on Claude Desktop v5.1231.0 or later), the tools stay off. The administrator has to remove whichever one is set. The iOS Simulator pane is in public beta.